At a university library, the research helper works for one developer's personal organization but throws an exception under the library's organization. Her handler inspects search results for an error code and never gets that far.

The explanation is an organization-level setting for the web search tool on Claude Platform. Web search is enabled by default, but an administrator can disable it, or restrict the domains it searches, in the Claude Console at platform.claude.com/settings/capabilities. While it is disabled, a Messages API request that includes the `web_search` tool is refused as a whole. The API returns a 400 `invalid_request_error` saying that web search is not enabled, so there is no search result carrying an error code.

She should catch that 400 at the request level and ask the library's administrator to turn web search back on at that Console page, with a domain restriction if the library wants one.